**Does a required Bash sandboxing policy guarantee sandboxed commands when Claude Code runs in an Anthropic-hosted environment?**

There's no such guarantee. In an Anthropic-hosted environment, Claude Code can start even though the dependencies that Bash sandboxing needs are missing. When that happens, it runs commands unsandboxed, so your organization's policy limits on files, hosts, and credentials don't apply to them. This differs from a Linux or WSL2 computer in your organization, where setting `sandbox.enabled` and `sandbox.failIfUnavailable` to `true` makes Claude Code exit at startup if the `bubblewrap` or `socat` package is absent. Administrators should count Anthropic-hosted sessions among the cases that can run outside the policy.